Six subsections for the study intervention (6.1-6.6) and three for discontinuation and withdrawal (7.1-7.3) have to be present before Claude finalizes the intervention part of a draft trial protocol. The first group makes up Section 6 of the protocol and the second makes up Section 7. Both counts appear as items on the quality checklist in `03-protocol-intervention.md`, the file that defines Step 3, Clinical Protocol Intervention Details, of the clinical-trial-protocol skill in Anthropic's anthropics/healthcare repository on GitHub.